**Q: Why does the inventory-planner skill want the dollar amount shown before it asks to draft POs?**

Because cash is what the owner is deciding about. The inventory-planner skill in Anthropic's Small Business plugin tells Claude to state the dollar total of the proposed purchase orders (POs) first and ask the question second, since unit counts alone do not tell the owner what they need to know. The skill's sample prompt shows the order:

> Ferguson: 8 items, 640 units, USD 4,180. Watsco: 3 items, USD 2,290.
> Total USD 6,470 across two POs. Draft them?

Each vendor's amount and the combined total of USD 6,470 appear before "Draft them?", so the owner knows the size of the commitment when answering.